**Questions engineers ask about identifying a Google service account to Anthropic**

With Workload Identity Federation (WIF), a Google Cloud workload exchanges a Google-signed identity token for a short-lived Claude API access token. A federation rule in the Anthropic organization decides which tokens qualify, using its `match` block.

*Can one prefix cover all of our service accounts?*
It can't. In a Google identity token, the `sub` claim holds the service account's numeric unique ID, such as `104892101234567890123`. That number is opaque and has no stable prefix, so `subject_prefix` should never appear in a rule for Google tokens.

*What goes wrong if someone adds a wildcard anyway?*
A `subject_prefix` with a trailing `*` matches arbitrary service accounts across every Google Cloud project, including projects you don't own. Any matching account could obtain a federated Anthropic token.

*What identifies the account instead?*
Two exact values do it together. Put the complete unique ID in `claims.sub` and the readable service account address in `claims.email`. A token passes only when it carries both. This command prints the ID:

```bash
gcloud iam service-accounts describe inference-worker@my-project.iam.gserviceaccount.com --format='value(uniqueId)'
```

*Why isn't the email enough?*
Someone could delete a service account and later create another with the same address. Google never reuses the unique ID, so pinning `sub` protects the rule in that case.

*How strict should the whole rule be?*
Make `match` as narrow as your use case allows. Four controls are available for that: an exact `claims.sub`, `claims.email`, `audience`, and, for `format=full` tokens on Google Kubernetes Engine (GKE), a `condition` on the project.